`["direct"]` as the value of `allowed_callers` limits a `_20260209` or later Claude API web search or web fetch tool to calls that Claude makes itself:

```json
{
  "type": "web_search_20260209",
  "name": "web_search",
  "allowed_callers": ["direct"]
}
```

The internal code execution step is bypassed, so dynamic filtering, which uses that step to filter search results, is disabled. In this form the newer versions can be used with Zero Data Retention (ZDR). For web fetch, remember that a website's publisher might retain parameters passed in the URL of fetched content.